Commuters who report lost items to a transit lost-and-found service can add a link to a picture of the missing bag. The developer turned off the agent's browsing and assumes that nothing can now reach an outside site.

On a self-hosted Claude Managed Agents server, that assumption is wrong for images and documents sent by URL. The server's web and MCP settings don't cover them. The Claude API can load them from any site, even with web tools off, and a URL can carry data to the site that it names.

Messages from the public are an untrusted source, so check their URLs before sending them to a session. An organization admin can also turn off images and PDFs by URL in the Claude Console, which affects every application in that organization.